A systems administrator meant to keep Claude's tools off outside websites in the Browser pane of the Claude desktop app. He set the value to `"off"`, Claude kept acting on external pages, and a warning was logged.

The `browserExternalPageTools` managed setting expects a specific string. In `managed-settings.json` it looks like this:

```json
{
  "browserExternalPageTools": "disabled"
}
```

The desktop app also accepts `"disable"`, and it takes both words in either case. Any other value leaves Claude's tools on. A non-empty string that isn't one of the two accepted values, such as `"off"`, also logs a warning, which is what he saw. By default the key is unset, so Claude's tools work on external pages. Only the desktop app reads this key, and the terminal CLI ignores it.